An idea for speeding up a chess-lesson commentary app exists only as a diff, because the money for testing ran out before anyone reached it. The developer, who calls the Claude API for every move explanation, wonders how to label that diff so a reviewer doesn't assume it was timed.

In a measured latency search, where many changes to a Claude API workload are weighed against each other on an eval, each lever gets a status in the options table, and the tag on its diff follows from that status. A change with status "not tried" is tagged *proposed*. The reason does not alter the tag: this row reads "not tried: out of budget", and a row reading "not tried: needs an eval" would be *proposed* too. The other two tags, *measured* and *quality not checked*, belong to changes that are kept, dropped or can't tell.